**Is it true that the Engineering plugin in anthropics/knowledge-work-plugins doesn't bundle any connector for build and deployment pipelines?**

That's true. Of the plugin's seven connector categories, CI/CD is the only one with no included MCP server, and its entry in the "Included servers" column of CONNECTORS.md is just a dash. Chat, source control, project tracker, knowledge base, monitoring and incident management each come with at least one. The category still exists, with the placeholder `~~CI/CD` standing for whatever pipeline tool the user connects. Four products are listed as options for it: CircleCI, GitHub Actions, Jenkins and BuildKite. GitHub Actions is only an option here, even though GitHub is the included server for source control.